**Q: I'd love the nicer chat features for my everyday writing, but on weekends I tinker with a little app that should talk to Claude. Can one signup handle both?**

You'll need to do two things. Sign up for a paid Claude plan to get the enhanced chat features, such as more usage and priority access during high-traffic periods. Then, separately, set up access to the Claude Console, Anthropic's developer platform, which provides the API keys that your weekend app needs. The app's Claude API usage is billed separately from the subscription. If the plan you pick is Claude Max, Ultra, or Team, it includes monthly credits for the Claude API.